The estate-and-tax-brief skill, one of the workflows in Anthropic's Claude for Financial Advisors plugin, reads a household's estate plan and checks it against account titling and beneficiaries, but it does not write estate paperwork. Its out-of-scope list contains a "No drafting" rule, which tells Claude never to draft or amend trust language, beneficiary forms or other estate documents.